A contractor is building a meeting widget for an agency that uses the government edition of Zoom. Her team also plans to serve the audio and video libraries from its own servers, and she needs to know where the embedded client accepts those addresses.

Component View, the embeddable mode of the Zoom Meeting SDK for Web, takes two string options for this in `client.init()`: `webEndpoint` and `assetPath`. The zoom-meeting-sdk-web skill, from the partner-built Zoom plugin in Anthropic's knowledge-work-plugins repository, groups both under ZFG, short for Zoom for Government. It describes `assetPath` as a custom path for AV libraries when self-hosting. Both sit beside the required `zoomAppRoot` container. The skill's outline of the types reads:

```javascript
await client.init({
  zoomAppRoot: HTMLElement,      // Container element

  // For ZFG
  webEndpoint: string,
  assetPath: string,             // Custom path for AV libraries (self-hosting)
});
```